**A block in another Bundle can stop a Claude Tag credential**

A domain entry doesn't have to be in the same Bundle as a credential to cause a refusal. If any Bundle, even one attached elsewhere, has an entry that blocks requests to one of the credential's hosts or its token endpoint, or holds them for approval, the credential request fails with status `400`. A partial block on certain methods or paths is enough. The error text refers to the entry as a "network rule." In the Claude Tag API (beta, limited to Claude Enterprise organizations), the code is `credential_host_restricted`.